The scvi-tools skill in Anthropic's Bio-Research plugin sets out basic quality control (QC) filtering in its data preparation reference. Cells are filtered with `min_genes=200` and `max_genes=5000`, only cells whose mitochondrial percentage `pct_counts_mt` is below 20 are kept, and genes are filtered with `min_cells=3`. In the code, `sc` is scanpy and `adata` is the AnnData object, with `pct_counts_mt` already calculated.

```python
sc.pp.filter_cells(adata, min_genes=200)
sc.pp.filter_cells(adata, max_genes=5000)
adata = adata[adata.obs['pct_counts_mt'] < 20].copy()
sc.pp.filter_genes(adata, min_cells=3)
```